A graduate student writing a thesis chapter on privacy-preserving data analysis needed more than a summary of how Anthropic studies usage trends; she wanted the technical design and evidence that the protections were evaluated. Anthropic's research paper on Clio is the place to look. Clio is Anthropic's system for aggregated, privacy-preserving analysis of how its products are used, and the paper gives detailed information on Clio's architecture and on Anthropic's privacy evaluations of it. The same paper also describes the different version of Clio that Anthropic uses to improve its safety systems. That safety-focused version is worth its own paragraph in her chapter, because its results can be linked back to individual accounts and strict access controls limit viewing to a small number of authorized staff.